**Installing what C# LSP needs**

C# LSP, the C# language server plugin for Claude Code, is not the only thing to install: the csharp-ls language server must be installed as well. Either of two commands does it:

```
dotnet tool install --global csharp-ls
```

or

```
brew install csharp-ls
```

The plugin's marketplace listing also sets a version requirement, which is .NET SDK 6.0 or later.